# Review comments on a team's Claude Code cheat sheet

A teammate submitted this draft for an onboarding wiki:

```
Ctrl+L   wipe the conversation
Ctrl+Z   quit
Ctrl+O   show chat text
Ctrl+G   open config
Alt+T    turn thinking off on any model
```

**`Ctrl+L`:** Nothing is wiped. The key forces a full terminal redraw and keeps both input and conversation history, so list it as the fix for a garbled or partially blank display.

**`Ctrl+Z`:** This suspends Claude Code to the shell, and `fg` resumes it. Mark it Unix only.

**`Ctrl+O`:** The entry undersells the transcript viewer that this key toggles. It shows detailed tool usage and execution, and each assistant message carries a timestamp and the model used. Lines that collapse by default are expanded, including MCP calls such as `Called slack 3 times` and `Message from @<sender>` previews from your other sessions. In fullscreen rendering, `?` inside the viewer shows its shortcuts.

**`Ctrl+G`:** It opens the prompt or custom response in the default text editor, and `Ctrl+X Ctrl+E` is the readline-native equivalent. The related `/config` setting is **Show last response in external editor**, which prepends Claude's previous reply as `#` comments that Claude Code strips on save.

**`Alt+T`:** The key toggles extended thinking on Windows and Linux, with `Option+T` on macOS. "Any model" is wrong, because thinking stays on for models such as Opus 5.5.

**Missing rows:** Add `Alt+P` (`Option+P` on macOS, with Option configured as Meta) to switch models without clearing the prompt, and `Alt+O` (`Option+O` on macOS) for fast mode. Add `Shift+Up` / `Shift+Down`, or `Ctrl+X` then `=` / `-`, to raise or lower the current session's effort level.